**The `api_actor` on connector request decisions**

`api_actor` marks an Enterprise Admin API key as the actor in the Activity Feed, the Compliance API's event log. When such a key approves or denies a connector request, or sets or removes a block, through Claude Enterprise's beta Connectors API, the feed records the write in that key's organization. A write that changes nothing isn't recorded. Viewing these entries takes a key with either `read:compliance_activities` or `read:org_audit`.